An Enterprise admin who wants a model unavailable in Cowork (the Claude Desktop app's agentic-work tab) and in unified Claude conversations can't rely on Claude Code's `availableModels` list in server-managed settings, which claude.ai stopped applying there on November 30, 2026. The tool for this is an organization model restriction. It has an exception: turning on the **Auto** option's setting, where the admin sees one, lets members who get Auto keep using disabled models it covers in Chat and Cowork. The restriction is set by disabling the model in **Organization settings > Models**, at claude.ai/admin-settings/models.